**Answering "How do I authenticate?" from a docs page**

A reader of a documentation site types "How do I authenticate?", and the site's lookup returns "Send the API key in the Authorization header." from `https://docs.example.com/auth`. One user message can deliver both to Claude Opus 5.6 (`claude-opus-5-6`) through the Anthropic Go SDK. The question travels as a text block, and the passage placed ahead of it travels as a Claude API `search_result` block.

```go
response, err := client.Messages.New(context.Background(), anthropic.MessageNewParams{
    Model:     "claude-opus-5-6",
    MaxTokens: 16000,
    Messages: []anthropic.MessageParam{
        anthropic.NewUserMessage(
            anthropic.ContentBlockParamUnion{OfSearchResult: &anthropic.SearchResultBlockParam{
                Source:    "https://docs.example.com/auth",
                Title:     "Authentication",
                Content:   []anthropic.TextBlockParam{{Text: "Send the API key in the Authorization header."}},
                Citations: anthropic.CitationsConfigParam{Enabled: anthropic.Bool(true)},
            }},
            anthropic.NewTextBlock("How do I authenticate?"),
        ),
    },
})
```